Two prototypes of a stock photography trend scout sit side by side. The one on Claude Managed Agents finds this month's design articles without any extra setup beyond its agent toolset. The one that calls the Claude Messages API answers from memory and never goes online. The developer suspects a bug.

The difference is by design. Both products offer web search, which gives Claude access to real-time web content, but they switch it on in different ways. In the Messages API, the request has to list a `web_search` tool in its `tools`; the Messages prototype was missing that entry. In Managed Agents, web search is part of the agent toolset and is on by default as soon as the toolset has been added.

The fix is to add a `web_search` tool, in a version such as the basic `web_search_20250305`, to the Messages API request's `tools`.